Five allowed fetches in a turn means five attempts, since failed web fetches count along with successful ones. Without a configured number, the Claude Messages API imposes no limit. With Resumable Messages (beta), a turn resumed by a resumption token is measured request by request, so it can make more calls overall than the number set. The web fetch parameter with these rules is `max_uses`:

```json
{"type": "web_fetch_20250910", "name": "web_fetch", "max_uses": 5}
```